Dele, a game developer, keeps several conversations going with his coding assistant, one for physics bugs and another for menu code. He often needs to move from one conversation to another or return to something he typed earlier, and he asked whether the editor had a command for that.

Version 2.1.339 of the Claude Code extension for VS Code added features to New Look, the extension's redesigned chat panel and sessions list. Among them are commands to jump between sessions and commands to jump between earlier prompts. New Look itself works from version 2.1.333, but these jump commands arrived in 2.1.339, so that is the version Dele should look for. To use New Look, he checks New Look (`claudeCode.newLook`) on the User tab of VS Code settings and reloads the window.